Users cannot tell which assumption value corresponds to which year unless a row of projection years (FY2025E, FY2026E, etc.) appears right under each scenario's title. For that reason the row is mandatory in all three assumption blocks, Bear, Base and Bull, each of which has a header merged across its cells and a complete set of discounted cash flow assumptions for every projected year. The layout is prescribed by DCF Model Builder, the `dcf-model` skill in the model-builder plugin of anthropics/financial-services.